Organization trust serves as the second option under the Claude API restrictions on cloud sandboxes with `limited` networking in Claude Managed Agents (beta). The first option is to move an affected call out of the sandbox. If a call can't be moved, check whether the organization that owns its credential can be trusted instead. Credentials from trusted organizations don't count as another organization's, except when a call triggers a Claude Code routine. Some calls fail with a key from any organization.